Over two years, a fitness-coaching startup has built its own detector for abusive chat messages. Now that the coach runs on the Claude API, a developer goes looking for a place to upload the detector so that it runs as part of the platform's safety checks.

No such place exists. The startup's workspace uses Enterprise Frontier Safeguards (EFS), a beta offering that gives eligible organizations Zero Data Retention, and EFS doesn't accept classifiers from customers. What checks the traffic is Anthropic's automated safety monitoring: automated systems that look for patterns of misuse across many requests.

The startup's part comes afterward. With EFS, those systems analyze data stored in the startup's cloud account, Anthropic Human Review is always off, and people at the startup review any findings. The developer should plan for that review work and drop the upload ticket.